`client.messages.create` on an `AnthropicVertex` client sends an end customer's request under Enterprise Frontier Safeguards (EFS, beta) on Claude Models on Google Cloud (Google managed). Install the Python SDK's Google Cloud support beforehand. The SDK turns the `user_profile_id` argument into the `anthropic-user-profile-id` header. Choose a `region` where the platform saved a bucket.

```python
from anthropic import AnthropicVertex

client = AnthropicVertex(project_id="my-project", region="us")

message = client.messages.create(
    model="claude-fable-5-2",
    max_tokens=256,
    messages=[{"role": "user", "content": "Hello"}],
    user_profile_id="uprof_011CZkZCu8hGbp5mYRQgUmz9",
)

print(message)
```